**Q: I've been avoiding adding more MCP servers to Claude Code because every tool's schema gets dumped into context at startup. Still true?**

That isn't the default behavior. MCP servers connect Claude to external services and tools, and at session start Claude Code loads just the tool names and server instructions from connected servers. The full JSON schemas stay deferred until Claude needs a specific tool.

Tool search is on by default, so idle MCP tools consume minimal context. Expect a low cost for a server until one of its tools is used. The names and server instructions do take some room, so the cost is small but not nothing.